**Code review: choosing the beta value for memory store calls**

A pull request adds memory stores to a Python service that calls Claude Managed Agents on the Claude API and sets its beta headers explicitly. A memory store is a beta, workspace-scoped collection of text documents that an agent keeps across sessions. The submitted change:

```python
MEMORY_STORE_BETAS = [
    "managed-agents-2026-04-01",
    "agent-memory-2026-07-22",
]
```

**Blocking: two betas on one call.** A memory store request that carries both values is rejected with a `400` error. The newer value is a replacement on these calls, not an addition:

```python
MEMORY_STORE_BETAS = ["agent-memory-2026-07-22"]
```

If this service is ever ported to Amazon Bedrock, the constant must change, because memory store requests there use `managed-agents-2026-04-01` and must omit `agent-memory-2026-07-22`.

**Resolved: concern about the listing.** The author asked whether changing the header would reshuffle the output of `GET /v1/memory_stores/{memory_store_id}/memories`. It will not. Under either header the endpoint returns results in a stable order that the server defines, and the `path_prefix` and `depth` parameters apply in the same manner.

**Approved: the seeding step.** The same pull request pre-loads reference material before any agent runs:

```python
client.beta.memory_stores.memories.create(
    store.id,
    path="/formatting_standards.md",
    content="All reports use GAAP formatting. Dates are ISO-8601...",
)
```

The shape is right: the store's `id` comes first, followed by the memory's `path` and its `content`. Seeding is optional, so a store that the agent is meant to fill by itself can skip it. This call is also a memory store request, so the single-beta rule above covers it wherever headers are set by hand.